**Reconnecting to the right machine on a cluster**

A Claude Code task left running through a Claude Desktop SSH session lives on one particular machine, and Desktop has to reach that same machine to pick it up again. An address that can send you to any of several machines, such as a cluster's login nodes, can keep Desktop from reconnecting to the task. To avoid this, save a single machine's hostname as the connection's **SSH host**.